During a live antiques auction, a bidding assistant on Claude Opus 5 needs the current high bid on every turn. The app inserts a note with the figure and removes it before the next request so that stale prices don't linger. Each removal alters the history and breaks the prompt cache, which requires an unchanged prefix.

The Claude API has a turn-scoped reminder for this. Send the note as a `"role": "system"` message in `messages` with `clear_at: "next_user_message"`, and leave it in the transcript on later requests. Deleting it would bring the cache miss back.

Plain mid-conversation system messages need no beta header, but this form requires `mid-conversation-system-clear-at-2026-08-21`. The models are the same for both: Claude Opus 4.8, 5, 5.5 and 5.6, Fable 5, 5.1 and 5.2, Mythos 5, 5.1 and 5.2, Sonnet 5.5 and 5.6, and Haiku 5.5.